To hide or collapse a skill in Claude Code while leaving its SKILL.md untouched, use `skillOverrides`. Two further keys shape the skill listing itself. Long descriptions are limited per skill by `skillListingMaxDescChars`, and the amount of context reserved for the listing goes up or down with `skillListingBudgetFraction`. Each key is accepted in `~/.claude/settings.json`, `.claude/settings.json`, `.claude/settings.local.json` and organization-deployed managed settings.